# How to Build a Schedule of Activities with the NIH/FDA Protocol Template

These steps follow Section 1.3 of `FDA-Clinical-Protocol-Template.md`, the NIH/FDA template for Phase 2 and 3 IND/IDE (Investigational New Drug or Investigational Device Exemption) trials that is bundled with the `clinical-trial-protocol` skill in Anthropic's healthcare GitHub repository. Section 1.3 is the Schedule of Activities (SoA).

1. **List every visit and every other contact.** The SoA must capture the procedures to be accomplished at each study visit and all contact with participants, so telephone contacts belong in it too.

2. **Enter the tests that drive decisions.** Any test used for eligibility, for participant randomization or stratification, or for deciding whether to discontinue the study intervention has to appear.

3. **Trim the remaining procedures.** Include only those that contribute to participant eligibility and to study objectives and endpoints. The template warns that other procedures may add unnecessary complexity and detract from recruitment, so they should be done sparingly and with consideration.

4. **State an allowable window for all visits.** Choose each window by considering feasibility and how relevant the time point is to the study endpoints. A pharmacokinetic (PK) study may allow little or no variation, with required time points measured in minutes or hours. A 6-month follow-up visit, by contrast, might have a window of several weeks.

5. **Check the schedule against the Schema.** Section 1.2, the Schema, holds the overview diagram of the study, and its time points should correspond to those in the SoA. If the schedule reads Visit 1, Day 0 and Visit 2, Day 30 ± 7, the diagram should show those same points.